**My app has no sign-in at all. Can Claude put something in front of it through the ngrok plugin, like Google login?**

It can, according to the ngrok plugin's listing in the Claude marketplace. A user who has added the plugin can ask Claude to put Google or Microsoft login in front of any app. An IP allowlist, meaning a list of the IP addresses that are permitted to connect, is the other option the listing names. A request might be as simple as "put Microsoft login in front of my app" or "add an IP allowlist to this app." The listing's wording is "any app," and the two login providers it names are Google and Microsoft.